**Q: Got "The response stream was malformed and no response was produced. Try again." in Claude Code. Did it even retry?**

Yes. This message comes from a stream that broke after Claude had completed only its thinking, before any text or tool call had started. When a dropped, duplicated or damaged stream event arrives at that stage, Claude Code re-issues the request. The turn ends only when the re-issued streams break the same way, and it ends with one of these:

```text
Part of the response never arrived and no response was produced. Try again.
The response stream was malformed and no response was produced. Try again.
```

The `The response above may be incomplete.` notice doesn't appear in this case.